**Q: Before writing any real code against Anthropic's Java SDK, shouldn't I verify every setter name programmatically so nothing is misspelled?**

The compiler already does that check. If you call a member that doesn't exist on an Anthropic Java SDK class, the build fails with `cannot find symbol`, and the error points at the wrong name. Write the code with the names you have, compile, and correct whatever is flagged.

A separate reflection program that enumerates members adds nothing to this, and it carries a cost. Its first build is slow enough that many environments move it to the background, which leaves you in a polling loop waiting for it. When you need to look up a name first, use `jar tf <anthropic-java-core jar> | grep -i <term>` or `javap -classpath <jar> com.anthropic.models....` instead.